# Practice problems: grounding Claude in a document's own words

These exercises cover quotes and citations as defenses against hallucination, which is model output that is factually incorrect or inconsistent with the given context.

**Problem 1.** A historian sends Claude a 45k-token oral history transcript and wants its main themes. What step should come before the analysis?

*Answer.* Extraction of word-for-word quotes. This is suggested for documents longer than 20k tokens, because having Claude quote first and perform the task second anchors the response in the real text.

**Problem 2.** Write that prompt in the layout of Anthropic's examples.

*Answer.* Wrap a template variable in XML-style tags, as the examples do with `<report>` around `{{REPORT}}`, and place the quote instructions below the tagged content.

```text
Identify the main themes of this transcript.
<transcript>
{{TRANSCRIPT}}
</transcript>

1. Extract the exact quotes most relevant to the main themes.
2. Describe the themes from those quotes only, citing each by number.
```

**Problem 3.** Anthropic's example of reviewing a privacy policy for GDPR and CCPA compliance has an instruction that the prompt above lacks. What is it?

*Answer.* A fallback. Claude is told to state "No relevant quotes found." if the extraction turns up nothing relevant. Otherwise the structure matches: exact quotes first, then a compliance analysis that refers to them by number and rests on nothing else.

**Problem 4.** The historian wants a colleague to be able to check the result. Name two ways citations help.

*Answer.* Claude can cite quotes and sources for each claim, which makes the response auditable. It can also verify after writing, searching for a quote behind every claim; a claim with no supporting quote must be retracted. Critical details still need validation, since neither method eliminates hallucinations.